The developer of a wedding venue finder is editing the agent in the browser. Blocking a spammy directory took seconds, but the form shows nowhere to say which country searches should favor or how much of a long page to keep.

The Claude Console splits these settings for Claude Managed Agents (beta header `managed-agents-2026-04-01`). Allowed or blocked domains are set on the agent form, in the `web_search` and `web_fetch` rows of the **Built-in tools** card. The other two settings are edited in the **Raw** view of the agent's configuration.

In that view, add `user_location` to the `web_search` entry to localize results, and add `max_content_tokens`, a positive integer, to the `web_fetch` entry to cap fetched content:

```json
{"name": "web_search", "user_location": {"type": "approximate", "country": "US", "timezone": "America/Los_Angeles"}}
```

```json
{"name": "web_fetch", "max_content_tokens": 50000}
```